**One setting to limit every app that lacks its own cap**

A customer with several linked apps may prefer not to enter a monthly amount for each. One setting covers them: it applies, whole and separately, to every linked app without an individual spend cap. It also catches an app whose individual cap is later removed. Where this setting was never made, that removal leaves the app with no cap at all. On Claude Platform's Linked billing beta, the setting is the customer's default spend cap.